Participants for a clinical trial might come from an inpatient hospital setting, outpatient clinics, a student health service or the general public. Naming that source is one of several suggested recruitment details, alongside the recruitment venues, the way potential participants will be identified and approached, the anticipated accrual rate, and the expected count of sites and participants inside and outside the U.S. Writers may put these items in the protocol or in the manual of procedures (MOP), according to Section 5.5 of the NIH/FDA template that Anthropic's Clinical Trial Protocol skill includes.